A structural biologist has an uncharacterized protein and wants to find its relatives. She isn't sure whether to compare its amino acid letters or its folded shape. Claude Science offers a toolkit skill for each approach.

`hmmer` handles profile and sequence searches. It runs phmmer, hmmscan, hmmsearch and jackhmmer against Pfam, UniProtKB and Reference Proteomes, and it is used for domain identification and remote homology, meaning distant relatedness between proteins.

`foldseek` searches by 3D structure rather than sequence. Its coverage is AlphaFold DB, PDB100, ESMAtlas and CATH, and its purpose is to find structural homologs that the sequence would miss.

To learn which domains her protein contains, she would use `hmmer`. If the sequence searches turn up little, `foldseek` lets her look for proteins with a similar structure instead.